**Do we have to build integrations for Drive, GitHub and Outlook ourselves?**

*New admin here. We use Google Drive, GitHub and Microsoft's suite. Does connecting them to Claude take engineering work on a custom integration?*

No custom build is needed for those. Claude has pre-built connectors, which are ready-to-use integrations with popular enterprise tools. The pre-built web connectors use Remote MCP, the web-based connector architecture. Your three tools are covered:

- **Google Drive:** access, search and reference Drive files in conversations.
- **GitHub:** browse repos, review PRs, search code and manage issues.
- **Microsoft 365:** connect Outlook, OneDrive, Teams and other M365 services.

These three are examples from a longer list of pre-built web connectors, so check that list for your other tools before you consider building anything.